**Handling a large query dataset**

Processing the data in batches is the recommended way forward when a query dataset is big enough to exhaust memory while being mapped onto a pre-trained single-cell reference model. The size of the query, meaning the new cells being added to an existing atlas, is identified as the reason for the failure. Anthropic's bio-research plugin records this cause and remedy as the "Memory error" row of the troubleshooting table in its scvi-tools skill's guide to reference mapping with scArches.